A tutoring app keeps students in extended sessions with an agent on a self-hosted Claude Managed Agents server. The developer wants the history condensed earlier than it is now, and has sketched a script that restarts sessions at a chosen size.

The server has a setting for this. `compaction.triggers` gives the context size, in tokens, at which a turn on a model compacts its history. Without a change, that point is about 90% of each model's context window.

The setting is keyed by model ID, so each model can have its own threshold. The lowest allowed value is `50000`, and every model listed must support compaction. It has no environment variable: the developer writes it in the server's YAML settings file and then restarts the servers.